The latest version of the ant CLI opens the `ant beta:sessions connect --web` viewer for a Claude Managed Agents session through a file in the system's temporary directory, and that file redirects the browser to the URL. A browser without access to the directory shows an error such as "File not found" or `ERR_FILE_NOT_FOUND`. The failed attempt doesn't count as opening the single-use URL, so pasting it within 2 minutes of printing still works.